An agent ran unattended for an hour and edited a file nobody expected it to touch. The on-call engineer needs to find the step where that happened and see exactly what was sent and returned.

For agents built on Claude Managed Agents, the Claude Developer Console offers a native visual timeline view of agent sessions, where a session is one run of an agent. It also has a debugging experience for examining any transcript in depth. This comes with the architecture: the whole run is already a record of events, with every model call, tool call, and result appended to a log.

The built-in observability console records every event. The engineer can scrub the timeline to the moment in question, open any step, and read its raw payload.